**Q: We organize Claude Tag access with bundles. Can a plugin ride along with a bundle, or with a connector I'm setting up?**

Both work. To have a plugin (a packaged set of reusable skills) apply wherever a bundle applies, open the bundle's page, click **Add** under **What's in it**, and choose **Plugin**.

For a connector, look at the connect form. Some forms show a checkbox for including the service's plugin; when it's there, keep it selected and the plugin gets added together with the credential.

With either route, sessions in the Slack channels where the plugin was added pick it up automatically. That applies to new threads, since a running thread keeps the plugins it started with.